**Coverage thresholds: 100%, 90% and identification**

Full coverage, 100%, is demanded for Level 1 competitors, each with efficacy/safety data or confirmation that such data are not public. Level 2 needs ≥90% of its competitors researched, while early-stage Level 3–4 competitors need at least to be identified along with their mechanism. The subject asset itself needs efficacy, safety, and dosing and route researched, unless those are confirmed not public. Meeting these thresholds ends the Research phase of Anthropic's asset-comps skill in the anthropics/life-sciences repository.